**Q: I've already got a shipment on its way, and my supplier only sells by the case. Will inventory-planner account for either of those?**

A: It accounts for both. The inventory-planner skill in Anthropic's Small Business plugin tells Claude never to size a reorder without subtracting inbound stock, meaning units already ordered but not yet received. Its warning is that double-ordering a slow item is how a business ends up with three years of it. For case quantities, Claude rounds to the vendor's pack size and says which direction it rounded. Every recommendation also shows its dollar cost, since the skill's view is that the owner is deciding about cash rather than units.